The maintainer of a warehouse inventory app keeps reverting parts of each diff from her Claude Fable 5.1 coding agent by hand. Asked for a low-stock filter, it also tuned a slow query and built two interpretations of "low."

A scope instruction in the prompt replaces that manual cleanup. Anthropic's recommended wording for Claude Fable 5.1 begins:

```text
If, while working or testing, you find a pre-existing bug, a performance concern, or behavior the task doesn't mention, don't fix, optimize or extend it in this change unless the requested behavior cannot work without it; report it as a follow-up in your summary. Where the task is ambiguous, implement the reading its wording and the surrounding code most directly support, state that assumption in your summary, and don't build for the other readings as well.
```

The first sentence directs findings like the slow query into the summary, where she can schedule them, with one exception for fixes the feature depends on. The second asks for a single interpretation of "low," with the assumption written down for her to check.